Something puzzles the developer of a video-game localization tool. A helper agent opens the dialogue files that the lead agent unpacked a minute earlier without any trouble, yet it seems unaware that the user told the lead agent to keep the pirate character's slang informal.

Both observations follow from how multiagent sessions work in Claude Managed Agents (beta). The coordinator (the lead agent) and its subagents (the helpers) share one container and one filesystem, so anything written to disk is reachable by all of them. Context is separate. Every agent runs in its own thread, a context-isolated event stream with its own conversation history, so the user's remark sits in the coordinator's thread only.

The developer therefore has the coordinator spell out such instructions in each task it delegates, or save them to a file in the shared filesystem and tell the subagent to read it.